**When the Claude API clears tool results, which ones go first? And does Claude just find a hole in the history where they used to be?**

The oldest results go first. When tool result clearing activates (the `clear_tool_uses_20250919` strategy of context editing, in beta behind the header `context-management-2025-06-27`), the API automatically clears tool results in chronological order, beginning with the earliest ones.

Nothing vanishes silently. The API puts placeholder text in the position of each cleared result, and that text indicates to Claude that the result was removed. Suppose an agent ran a search at the start of a session and read a file much later. The search result is older, so it is cleared ahead of the file contents, and Claude receives a placeholder where the search output had been.